The typed `Model.*` constants in the Anthropic Java SDK, found in `com.anthropic.models.messages`, name Claude models, but they lag behind model launches. `MessageCreateParams.builder()` also has a `.model(String)` overload, and that form works for every model id. The request below selects Claude Opus 5.6 with the plain string `claude-opus-5-6`.

```java
MessageCreateParams params = MessageCreateParams.builder()
    .model("claude-opus-5-6")
    .maxTokens(16000L)
    .addUserMessage("Name the largest ocean.")
    .build();
```